`BrowserJavaScriptExecInput` is the input object for the `javascript_exec` action of the Claude Messages API browser toolset. It has two fields. The first, `text`, is a string holding the JavaScript to execute in the page context. The second, `tab_id`, is an optional string or null that names the tab to act on, with the active tab as the default when it is omitted.

```
BrowserJavaScriptExecInput object
  text: string
  tab_id: optional string or null
```